Reading and deleting through the Compliance API's content endpoints are granted by separate scopes on a Compliance Access Key. For deletes, the key is created with `delete:compliance_user_data`. For reads of chats, files, projects, project attachments, or sessions, and for looking up users and group members, the scope that the key needs is `read:compliance_user_data`.